**Q: Beta features in the Anthropic Python SDK: same create call or a different one?**

A different one. A Messages request that uses beta features goes through `client.beta.messages.create` and includes a `betas` argument. A request without betas uses `client.messages.create`. If one function must handle both cases, choose the method at run time, as the Claude Cookbook guide "Cost Optimization on the Claude API" (August 9, 2026) does in its agent loop:

```python
create = client.beta.messages.create if betas else client.messages.create

extra = {}
if betas:
    extra["betas"] = betas

r = create(model=model, max_tokens=4096, messages=messages, **extra)
```

Here `client` is `anthropic.Anthropic()`, and `betas` defaults to `None`.